**Getting 1M context for Opus 4.6 and Sonnet 4.6 on cloud providers in Claude Code**

An administrator running Claude Code on Microsoft Foundry, Amazon Bedrock, or Google Cloud's Agent Platform who wants a 1M window for Opus 4.6 or Sonnet 4.6 must mark every variable that names one of those models, since marking one variable doesn't cover the others. The mark is the `[1m]` suffix at the end of the model ID. Requests still carry the plain ID, as Claude Code strips the suffix first. Leave it off any model that does not support 1M context.